**Once I've answered the intake questions for a new matter in employment-legal, am I automatically working in it?**

Not yet. The matter-workspace skill, in the employment-legal plugin of Anthropic's claude-for-legal repository, tells Claude not to auto-switch to a newly created matter. After the intake, `/employment-legal:matter-workspace new <slug>` sets up three files in `matters/<slug>/`, where the slug is the matter's short identifier. It writes `matter.md` from a template, seeds `history.md` with a single "Opened" entry and creates an empty `notes.md`. Claude is then to ask whether you want to move to the new matter, offering the command for it:

```
/employment-legal:matter-workspace switch <slug>
```

Until you switch, the new matter exists but has not been made the active one.